**Who messaged whom in a multiagent session?**

When one thread in a multiagent Claude Managed Agents session passes a message to another, the event log records the direction. The origin of an incoming message is in `from_session_thread_id`, a field on the `agent.thread_message_received` event. The destination of an outgoing message is in `to_session_thread_id`, a field on the `agent.thread_message_sent` event. A log viewer can use those two ids to label each cross-thread message with the thread at its other end.